The spend-cap 429 is a `rate_limit_error` that the Claude API returns once an organization reaches its usage tier's monthly spend cap. It carries no `retry-after` header, and sending the request again does not clear it: calls keep failing until access resumes. Because of this, an application should put a limit on the number of retries it makes after any 429 response.